An events company runs one ticketing agent for many venues, and each venue has its own login to the booking system. The developer has been cloning the agent per venue because he assumed the token belonged in the agent definition.

In Claude Managed Agents (beta), an agent declares its Model Context Protocol (MCP) servers by name and URL, with no authentication tokens. Credentials arrive later, when a session is created, through the `vault_ids` parameter. A vault is a collection of credentials, registered one time and then referred to by its ID. One reusable agent can thus serve every venue, while each session authenticates with its own credentials.

The parameter's spelling depends on the SDK language:

| Language | Name |
| --- | --- |
| Python | `vault_ids` |
| Java | `vaultIds` |
| PHP | `vaultIDs` |
| C# | `VaultIds` |
| Go | `VaultIDs` |